**Q: Turned off the intro DMs when launching Claude Tag. Can I still send them?**

Yes, from the Claude Tag admin page at `claude.ai/admin-settings/claude-tag`. Find the row labeled **Let people know they can talk to Claude**, select **Notify members now**, and confirm. Claude then sends the getting-started direct messages to members of your Slack workspace. These DMs don't count toward your usage. Once they have gone out, the row reads **Members notified**.

The row matches the **Let members know they can now tag Claude** toggle on the launch step. It doesn't exist if you paired a whole Slack Enterprise Grid; in that setup the admin page has no row for these messages.